**What is `tool_info` in Inference hooks, and why are its fields missing?**

*My parser expects nulls for unknown values. Also, can I use it to tell what a tool has access to?*

Every `tool_use` block in a tool call frame, the request that Inference hooks (Claude Enterprise only) send your AI security server when Claude calls tools, includes a `tool_info` object. It identifies who runs or provides the tool. It says nothing about what the tool can reach, so it can't answer your access question.

Change the parser as well: `type` is the only field guaranteed on every tool. Anything inapplicable or unknown is omitted from the object and is never sent as `null`. The whole object can be this small:

```json
{"type": "client"}
```